A research analyst's assistant pulls figures through a Model Context Protocol (MCP) tool, but by the time the numbers reach her summary, the references have vanished. The developer supporting her pastes sources back in by hand, and he cannot tell which results may be passed along to others.

Both problems are in scope for the MCP Financial Services Interest Group (FSIG). Under data lineage and citation, the group identifies how clients can trace financial data returned through MCP back to its source and preserve citations when presenting it. Under data handling, it examines what information a client needs when a tool result contains data subject to usage or redistribution restrictions. The developer can bring the lost references as a lineage and citation case and the pass-along question as a data handling case. Legal interpretation of any restriction remains outside FSIG's scope.